`block.type == :tool_use` identifies the tool calls among the content blocks of `stream.accumulated_message` in the Anthropic Ruby SDK. On each such block, `block.input` holds the tool input (the call's arguments) in parsed form once the Claude API stream has ended. That removes any need to join the `partial_json` fragments sent during streaming and parse them by hand. The stream here is one created by `client.messages.stream` with `tools:`.

```ruby
message = stream.accumulated_message  # waits for the end of the stream

message.content.each do |block|
  puts block.input if block.type == :tool_use
end
```